**Code review: request settings for a long-running Claude Opus 5.6 agent**

The pull request configures a Claude API agent on Claude Opus 5.6. It uses compaction (in beta), which summarizes the conversation, triggered at a token threshold. The agent runs ten-minute test suites with the default prompt cache. These settings are under review:

```json
{
  "max_tokens": 4096,
  "output_config": {"effort": "xhigh"}
}
```

**Comment 1: the limit is too low.** Claude Opus 5.6 wrote longer compaction summaries than Claude Opus 5.5 in Anthropic's tests, and at 4,096 it often gave back nothing for long conversations. The general minimum is 16,000, but `xhigh` effort, like `max`, calls for 64,000 or more with a streamed response:

```json
{
  "max_tokens": 64000,
  "output_config": {"effort": "xhigh"}
}
```

Our Go service needs the same change to `MaxTokens`. C# uses that spelling too, while Java and PHP use `maxTokens`.

**Comment 2: apply it everywhere.** With threshold compaction, each request that enables compaction needs this limit. Otherwise the summary can be clipped or absent without any error. If we move to on-demand compaction, the limit goes on the request asking for the summary, plus handling for a missing one.

**Comment 3: change the cache duration.** Ten-minute suites outlive the 5-minute default, and Claude Opus 5.6 can be more likely to run long tests. Use the 1-hour cache duration. Its writes are pricier, yet Anthropic saw roughly 20–25 percent lower cost on tasks with long commands.